`--profile` and `ANTHROPIC_PROFILE` name a configuration profile for the `ant` CLI, and that profile can be used instead of your Google Cloud settings. An API key, an authentication token, or an Anthropic federation variable can do the same. None should be set before you use `ant` with Claude Models on Google Cloud (Anthropic managed). This clears the profile variable and the five federation variables:

```bash
unset ANTHROPIC_PROFILE ANTHROPIC_FEDERATION_RULE_ID ANTHROPIC_ORGANIZATION_ID \
  ANTHROPIC_SERVICE_ACCOUNT_ID ANTHROPIC_IDENTITY_TOKEN ANTHROPIC_IDENTITY_TOKEN_FILE
```